A router that hands turns between models should not assume that reasoning transfers equally in both directions. With one model on the Claude API, a handoff into Claude Fable 5.2 or Claude Mythos 5.2 drops the reasoning, while a handoff out of either of them to that model retains their thinking blocks. The model with this direction-dependent behavior is Claude Opus 5.6.